After a config writer is ported, an operations engineer notices that keys with empty values have vanished from the output. He wonders whether skipping them is what Python did.

Row 12 of the run1-toml difference report, from Anthropic's code-migration-kit-with-claude-code, examined this for toml 0.10.2's `encoder.py`. For a null entry in an inline table, Python emits `k = "None"`. Translation A, which followed the rulebook, emitted `k = "null"`, so the entry survived with different text. In Translation B, the scratch baseline, `dumpInlineTable` silently dropped null and undefined entries, although its documentation claimed to mirror Python. Python skips None only in the scalar branch of `dump_sections`.

The report ruled "rulebook right", in A's favor, because B drops data. Both translations share the `"null"` versus `"None"` text divergence, and the report recommended declaring it accepted, as Amendment 7.